A senior estimator sees that the CAD tool marked every cutting path as valid and asks why the quote still shows one operation as failed and leaves its minutes out.

The Claude for Manufacturing plugin's CAD adapter reference does not rely on Fusion's `isToolpathValid`, which only says a path can be cut. It does not say the path cuts the right place, and a path reported valid has cut the wrong region of a part. So each operation is verified by geometry after generation: the toolpath points are read and tested against the operation's intent, which is outside the boss for a profile, inside the pocket boundary for a pocket, and within the hole radius for a bore. The record per operation holds the points read, how many satisfy the intent, and pass or fail. A failed operation is fixed or dropped, never timed.